# Worked example: reviewing hundreds of documents with Claude Managed Agents

**The job.** A developer has hundreds of documents that need review. The work comes in many pieces, which is the situation Anthropic described when it announced dynamic workflows for Claude Managed Agents on October 9, 2026. The feature was in beta at that announcement and was aimed at large jobs, with a review of hundreds of documents as the stated example.

**The configuration.** To turn dynamic workflows on for the reviewing agent, the developer sets its `multiagent` field to this value:

```json
{"type": "multiagent_20261001", "workflows": {"type": "enabled"}}
```

The developer also uses the system prompt to tell the agent when to start a workflow run, which is the name for the server's background execution of the agent's program.

**The agent's part.** Faced with the review, the agent writes a program. That program does two things in order:

1. It sends many agents out to work on the review, and it does so in phases.
2. It merges what those agents bring back.

**The division of labor.** The developer supplied the field value and the guidance in the system prompt. The program that dispatched the agents and combined their results was written by the agent, since in a dynamic workflow the agent is the author of that code.